**So the interface scores in a Binder Gauntlet report are basically predicted affinity, and I can rank my binders by them?**

They are not affinity. The Binder Gauntlet guide in Anthropic's anthropics/life-sciences repository says interface scores measure a structure predictor's confidence in a modelled interface. A good report therefore does not rank designs by "affinity" and does not call any design a binder. Developability numbers are described with the same care: they are descriptors shown against reference proteins, with no pass or fail where the literature gives no threshold. For what the run left uncovered, read the last section of the validation dossier, which lists what was not assessed.